An astronomy Q&A site already lets Claude run calculations through an older code execution tool. When the developer adds `web_search_20260209` so that answers include recent observations, the Claude API rejects the request.

Web search and web fetch in versions `_20260209` and later apply dynamic filters to results, and they use code execution internally to do it. The API does not accept older code execution versions next to them. If the site keeps its own `code_execution` tool, that tool must be `code_execution_20260120` or later.

If the tool was only there for the filtering, it can be left out entirely:

```json
{"type": "web_search_20260209", "name": "web_search"}
```

Whenever dynamic filtering runs, the API provisions code execution for the request on its own, and both tools share one execution container. On models without programmatic tool calling, the `_20260209` web tools need `allowed_callers: ["direct"]` instead.